**Annotated trace: following one DCF request through the container**

This trace follows a Python SDK request that asks `claude-opus-5-6` for a discounted cash flow (DCF) model using two Agent Skills, the instruction-and-script folders that the Claude API runs through code execution. A custom DCF analysis Skill must be uploaded beforehand. Assume its `SKILL.md` has `name: dcf-analysis`.

```python
import anthropic

client = anthropic.Anthropic()
dcf_skill_id = "skill_01AbCdEfGhIjKlMnOpQrStUv"  # from the create response

response = client.messages.create(
    model="claude-opus-5-6",
    max_tokens=4096,
    container={
        "skills": [
            {"type": "anthropic", "skill_id": "xlsx", "version": "latest"},
            {"type": "custom", "skill_id": dcf_skill_id, "version": "latest"},
        ]
    },
    messages=[
        {"role": "user", "content": "Build a DCF valuation model for a SaaS company"}
    ],
    tools=[{"type": "code_execution_20250825", "name": "code_execution"}],
)
```

**Stage 1, metadata discovery.** The name and description of the Excel Skill and of the DCF Skill are placed in the system prompt.

**Stage 2, file loading.** Both Skills' files are copied into the code execution container. Directories follow `/skills/{skill-name}/`, so the custom files appear under `/skills/dcf-analysis/`. A path built from `skill_01AbCdEfGhIjKlMnOpQrStUv` would point to the wrong place, because the ID is not used as the folder name.

**Stage 3, automatic use.** The user message names neither Skill. `claude-opus-5-6` loads and applies each one when it is relevant to the request.

**Stage 4, composition.** The two Skills work together within the single request, pairing the custom valuation procedure with Anthropic's Excel Skill to produce the financial model.

The `tools` entry is required. Pre-built and custom Skills both depend on the code execution tool, here `code_execution_20250825`.